A paid baseline run measures cost per task for a Claude API project by running the project's eval or, when there is no eval, replaying a representative sample of real requests. The resulting `usage` objects are rolled up per task. Because the run spends real API money, the `/claude-api cost-optimize` workflow states the expected cost from token estimates and live pricing, and gets the user's approval before running it.